**Q: I'm new to Anthropic's Data Analyst plugin. I assume `/validate-data` only works if I upload a finished report file?**

A: No, a file is only one of five accepted forms. The `/validate-data` command, which reviews an analysis before it is shared with stakeholders, can take the analysis as any of these:

- a document or report already in the conversation
- a file, which can be markdown, a notebook or a spreadsheet
- SQL queries and their results
- charts and their underlying data
- a description of methodology and findings

The last form means that you can explain how you did the analysis and what you found, with no report file at all. The usage is `/validate-data <analysis to review>`.